Lucía runs internal communications at a nonprofit and holds the Admin role on its Claude Team plan. A colleague built a useful artifact, and she wants to put it in the spotlight, take down an outdated one, and report how much the showcase gets used.

The feature involved is Explore, which is in beta, and its permissions are split on Claude Team and Enterprise plans. Admins, Owners and the Primary Owner can feature or remove artifacts on Explore, so Lucía can handle the first two tasks herself. Viewing Explore usage is limited to Owners and the Primary Owner, so her report has to come through one of them. The same two roles alone can turn Explore on or off. Members with the User role have none of these three permissions.